Seeing every research question and response across all interviews in one bird's-eye view is the job of the research overview, while exploring a specific insight is the job of conversation threading. Anthropic's case study lists both among the aspects of qualitative research for which Claude is used by Quillit, a product that Civicom developed for market researchers.